Three inputs of 15,000 tokens each add up to 45,000, which is more than Voyage AI by MongoDB's contextualized chunk embedding models, `voyage-context-4` and `voyage-context-3`, ordinarily allow: the combined total across all inputs is capped at 32,000 tokens. A limit of 120,000 tokens is available under one condition. A developer preparing retrieval data for Claude with `contextualized_embed()` gets it by setting `enable_auto_chunking` to `true`.